**"ZDR" during the EFS ZDR rollout**

"ZDR" abbreviates zero data retention, and two Claude API arrangements carry it in their names: Legacy ZDR and EFS ZDR (Enterprise Frontier Safeguards, in beta). For as long as EFS ZDR is rolling out, Anthropic's documentation uses the bare term for Legacy ZDR. The one place where that reading does not apply is the Enterprise Frontier Safeguards guide.